The ticket for a financial-report summarizer reads, in full, "switch the backend to Opus." No version number is given, and the developer can see several Opus releases to choose from.

On the Claude API, a bare "opus" resolves to Claude Opus 5.6, whose model ID is `claude-opus-5-6`. A ticket that said "opus 5.6" would lead to the same string. It is easy to assume that `claude-opus-5` is the general name for the current release, but that ID is a distinct model, Claude Opus 5. To check the model before deploying, the developer can call the Models API, which reports a model's live details, over raw HTTP:

```bash
curl https://api.anthropic.com/v1/models/claude-opus-5-6 \
  -H "x-api-key: $ANTHROPIC_API_KEY" \
  -H "anthropic-version: 2026-10-21"
```